**Q: I keep seeing "adaptive thinking" and "effort" mentioned together for Claude. Are they two names for the same thing?**

No, they do different jobs and you use them together. Adaptive thinking is the thinking configuration to adopt on Claude 4.6 and later models, replacing the extended thinking setup that integrations built for earlier generations used. Effort is the control that governs how deeply Claude thinks on those models.

A migration in the Claude API therefore has two steps: switch from extended thinking to adaptive thinking, and then tune depth through effort. Carrying over the old `budget_tokens` setting is not a safe shortcut, since Claude 4.7 and later models return a 400 error when a request includes it.